**Q: What stops strangers from using my API budget if I put the Chat SDK × Claude Managed Agents quickstart online?**

Only `getUser`, and the demo version trusts every caller. The quickstart's production notes say to replace it with your real session lookup and return `null` for anonymous requests, since it is the only thing between the public internet and your API budget.

Once real auth is wired in, `/api/chat` returns 401 whenever `getUser` returns `null` or throws. The shipped demo never returns 401.

The notes also advise gating spend even behind auth. You can check the resolved user ID against an allowlist inside `getUser`, or rate-limit per thread in the message handler.